**Shrinking older context in Claude Code while leaving recent turns alone**

In a long Claude Code conversation, the early part may be fine in condensed form while the latest turns need to stay exactly as they are. Version 2.1.141 (May 13, 2026) offered that split: earlier context was compressed and recent turns were preserved. The option lived in the Rewind menu under the label "Summarize up to here".